**Q: My understanding is that while Westlaw Deep Research is running, Claude is only supposed to message me when something has actually moved forward. Do I have that right?**

Yes. The `cocounsel-legal:deep-research` skill in the CoCounsel Legal plugin has Claude check the research status repeatedly, but it tells Claude to update you only when there is something new to say. That means a step has completed or a new step has started. Claude is told not to repeat the same status, so a check that shows no change should produce no new message.

The skill also governs the tone of those updates. Claude is to communicate in plain language, as if narrating the research process, and to speak about the research itself, leaving out mechanics such as polling and status checks.